On Monday morning, Aisha's supervisor at the lab mentions having given her access to a grant-writing workspace in Claude. Aisha doesn't know where to look for it or whether she is allowed to change anything.

Claude's project sharing, available on Team or Enterprise plans, answers both questions. When someone shares a project with a user, that user receives an email notification about the new shared project and their permission level. The email tells Aisha whether she has "Can view," which lets her see the contents and chat within the project without editing it, or "Can edit," which lets her modify instructions and knowledge.

To find the project itself, she goes to her Projects section in Claude and opens the "Shared with you" tab, where projects that others have shared with her appear.